An event ticketing company pasted a set of public keys into its configuration at launch. Later, agent sign-ins start failing because incoming JWTs name a key ID that the server has never seen.

Anthropic rotates the keys that sign workload authorization grants, the short-lived JWTs that identify agents in Claude Managed Agents. The feature is in beta and available by request. A fixed copy of the keys will go stale, so the authorization server should refresh its key set in two situations: regularly, and whenever a grant has a `kid` (the key identifier in the JWT header) that it doesn't recognize. The developer replaces the pasted keys with a fetch from the `jwks_uri` listed in `/.well-known/openid-configuration` under the customer's issuer URL. That fetch happens only after `iss` matches a stored customer issuer.